Finding every change-of-control clause across 500 contracts is one task, and deciding whether a given clause is actually triggered by a particular deal structure is another. Luminance and Kira are good at the first and less good at the second, which calls for judgment. That assessment is made by `ai-tool-handoff`, a skill in the corporate-legal plugin of Anthropic's `claude-for-legal` GitHub repository that manages handoffs of bulk clause extraction to those tools.